**Is every edit to an allowed field safe on a resuming Claude request, or can one still be rejected?**

One can still be rejected. The Resumable Messages beta (header `resumption-2026-10-08`) lets a resuming request, which continues a stopped turn with a resumption token, change a few fields, including the `thinking.block_binding` setting. A change to a field like that one can alter the blocks that Claude sees.

The request returns `resumption_request_changed` when two conditions hold together:

1. The change does alter the blocks that Claude sees.
2. The token came from a stop at `max_tokens` or at the server timeout, which is how long the API works on one request.

After either of those stops, leaving `thinking.block_binding` at its earlier value removes that setting as a cause of the error.